An engineer at a logistics firm is writing a Python service that has an agent process large batches of freight invoices. She wants her editor to autocomplete the agent's configuration and the progress events, and she has started writing her own type definitions for them.

Hand-written types are unnecessary. Her setup uses dynamic workflows in Claude Managed Agents (beta), where an agent writes a workflow and starts a run of many agents. The SDK release that adds dynamic workflows ships types for the `multiagent_20261001` block, named `BetaManagedAgentsMultiagent20261001Params` in both Python and TypeScript. That release also types every `workflow_run.*` event.

For Python, those types need SDK version 1.13.0 or later. With such a version installed, she can drop her own definitions and pass the block to `client.beta.agents.create`:

```python
multiagent={"type": "multiagent_20261001", "workflows": {"type": "enabled"}}
```